Jonas, a data analyst, checks on background jobs while he waits. One morning the list in Claude Code looks shorter, and the entries for work that he never started himself have disappeared. He wants to know where they went.

They are grouped rather than gone. Claude Code 2.1.285 changed the `/tasks` command so that the background work Claude Code runs for itself is folded under a single row labeled "System tasks". To see those tasks, Jonas runs the command:

```
/tasks
```

He then presses Enter on the "System tasks" row, which shows the tasks inside it. The folding applies to Claude Code's own background work, so that row is the place to look for anything of that kind on version 2.1.285.